Several applications inside one organization draw on the same 1 TB allowance when they store files for Claude, because total storage is counted per organization. A separate ceiling applies to each individual upload, which may be no larger than 500 MB. A 450 MB document is within the per-file maximum, while a 600 MB one exceeds it no matter how much storage remains. Both figures are the capacity limits of the Claude Files API.